Neither `esptool` nor `pyserial` has to be installed by hand before onboarding an M5Stack Cardputer-Adv for the Code-with-Claude Makers kit. The first time the onboarding scripts run, they install `esptool` automatically, and a vendored (bundled) copy of `pyserial` is already part of the upstream `moremas/build-with-claude` repository. This is how dependencies are handled for the cwc-makers plugin in Claude Code.